`dd-meeting-prep` is the skill in the Private Equity plugin for Claude that prepares users for due diligence meetings. The meetings it is described as covering are management presentations, expert network calls, customer references, and advisor sessions. For these, it generates targeted question lists, benchmarks to reference, and red flags.